`format` values on string fields come from a list of ten in Claude API structured outputs, which hold responses and tool inputs to a JSON schema. Four describe time: `date-time`, `date`, `time` and `duration`. Five describe addresses: `email`, `hostname`, `uri`, `ipv4` and `ipv6`. The last is `uuid`.

```json
{
  "type": "object",
  "properties": {
    "contact": {"type": "string", "format": "email"},
    "renewal": {"type": "string", "format": "date"}
  },
  "required": ["contact", "renewal"],
  "additionalProperties": false
}
```